**Packaging a Go function so an agent's calls reach it**

A greenhouse monitoring product has a Go routine that reads soil moisture. The agent's configuration already lists a tool for this under a particular name, and the developer wonders what kind of value to hand the SDK and whether the name can be chosen freely.

The session tool runner for Claude Managed Agents in the Go SDK (beta) executes allowed custom tool calls from a list given in `anthropic.SessionToolRunnerOptions.Tools`. Entries in that list are `anthropic.BetaTool` values, built with `toolrunner.NewBetaToolFromJSONSchema`. Each must be named as it is on the agent, so if the agent's tool is called `read_moisture`, the Go tool uses `read_moisture` too.

```go
runner := client.Beta.Sessions.Events.NewToolRunner(runCtx, session.ID, anthropic.SessionToolRunnerOptions{
    Tools: []anthropic.BetaTool{readMoisture},
})
defer runner.Close()
```

Here `readMoisture` is the value built that way, and `runCtx` is the context shared with the app's event loop.